If the demo tenant alice creates a session and the same request is then sent with bob's bearer token, the answer is a 403, because sessions belong to the tenant that created them. The agent's own server, `server.py`, leaves this authentication out. In the Kubernetes tier of the Claude Cookbook recipe "Hosting your agent", which hosts a Python Claude Agent SDK agent, the job of checking who is calling and passing along only `session_id`s owned by that caller falls to the gateway placed in front of the agent.